**I'm trying the resumption beta in the Anthropic Ruby SDK. A response stopped halfway through a tool use block, and I can't find that block in the accumulated message's `content`. Where did it go?**

Look in `incomplete_content`. In `client.beta.messages.stream`, with `resumption` enabled and the `resumption-2026-10-08` beta, a response can stop in the middle of a block. `stream.accumulated_message` holds the cut-off block in `incomplete_content`, not in `content`.

You can also detect it while streaming. The `ContentBlockStopEvent` for the block that was cut off has `event.incomplete` set to `true`, and its `event.content_block` is an `incomplete_*` block, such as `incomplete_tool_use` in your case. Check `event.incomplete` before treating a stopped block as finished. This behavior belongs to the beta and depends on `resumption` being enabled.